**Complaints to a local supervisory authority**

The local supervisory authority is where a person can lodge a complaint if they feel Anthropic has not adequately addressed their privacy rights request. Making that complaint is a right of the requester. Anthropic states this right in its guidance on requests about personal data that may be in the material used to train models such as Claude, which covers consumer products such as Claude Free, Pro and Max.